**Q: What's the `sep-NNNN.yaml` file I keep seeing mentioned for MCP conformance tests?**

That is the traceability file defined by SEP-2484, a Model Context Protocol Process SEP created 2026-03-27 that reached Final status. It is a structured YAML file kept in the MCP conformance repository, with the SEP's number in place of `NNNN`. The file goes through each normative requirement in the SEP's Specification section and either names the conformance check that exercises it or documents why that requirement is excluded from testing. It accompanies the conformance scenario that a Standards Track SEP with observable protocol behavior needs before moving from `Accepted` to `Final`. SEP-2484 is preserved as a historical record of the accepted design, and the current MCP specification is authoritative for later changes.